**Questions and answers on multi-agent architecture patterns**

*How many coordination patterns does Anthropic identify?*
Five. Its January 23, 2026 article "Building multi-agent systems: When and how to use them" says most multi-agent architectures use generator-verifier, orchestrator-subagent, agent teams, message bus or shared state.

*Which one fits a task that breaks down clearly?*
Orchestrator-subagent. A lead agent does the planning and delegates, and every subagent ends after one bounded task.

*What if the subtasks are parallel, independent and long-running?*
Agent teams are meant for that case. A coordinator assigns the work, and the teammates persist across assignments.

*Is there a pattern with no central coordinator?*
Shared state has none. Agents read from and write to a shared store directly, which suits collaborative work in which they build on each other's findings.

*What suits an event-driven pipeline whose set of agents keeps growing?*
A message bus, where agents publish and subscribe through a router.

*Which pattern is for quality-critical output?*
Generator-verifier, provided the evaluation criteria are explicit. The generator and the verifier loop until the output is accepted.

*Does an orchestrator always need a separate agent to check its subagents' work?*
Not always. Anthropic noted in the article that more capable orchestrator models, with Claude Opus 4.5 as its example, are increasingly able to evaluate subagent work themselves without a separate verification step. It added that a verification subagent, an agent devoted solely to testing or validating work, remains valuable with less capable orchestrators, when verification calls for specialized tools, or when a team wants explicit verification checkpoints enforced in its workflow.